A city transit planner, Lucía, has finished crunching ridership numbers. Three deliverables remain: a polished chart for a printed report, something council staff can click through and filter, and a check that her reasoning holds up before anyone reads it.

Anthropic's Data Analyst plugin, found in anthropics/knowledge-work-plugins on GitHub, has a slash command for each. `/create-viz` creates publication-quality visualizations with Python, which serves the printed report. `/build-dashboard` builds interactive HTML dashboards with filters and charts, which is what the council staff would click through. `/validate` performs QA (quality assurance) on an analysis before sharing, with methodology, accuracy and bias checks. The first two differ in output: `/create-viz` works in Python toward publication-quality charts, while `/build-dashboard` produces an interactive HTML page. Lucía would run `/validate` before sending either one out.